The Managed Agents advisor is a consultant model attached to an agent in Claude Managed Agents (beta). While a turn is still under way, the session's primary thread, the main conversation that the agent runs in, can go to it for strategic guidance. Typical uses are settling on an approach before starting, finding a way forward when stuck, and getting work reviewed before finishing. It is set up on the agent, as the `advisor` member of the `multiagent` block:

```python
multiagent={
    "type": "multiagent_20261001",
    "advisor": {"type": "enabled", "model": "claude-opus-5-6"},
}
```